**Q: I only want a quick tax estimate from Anthropic's small-business plugin. Surely the tax-prep skill can skip the bookkeeping part?**

The skill is written not to skip it. Its instruction to Claude is "Books first, then tax materials," and it says the dependency is not optional. The stated reason is that "an estimate calculated on unreconciled books is a number the owner will send to the IRS." So tax-prep runs `month-end-prep` to settle the books before `tax-season-organizer` calculates anything. This doesn't always mean redoing a close, because months that are already closed are only verified. If items remain open and you tell Claude to proceed anyway, the skill has them recorded as a stated assumption in the deliverable.